**We run user-submitted plugins and scraped-code analysis. Two workspaces or two projects?**

*Both workloads are untrusted. We're self-hosting Managed Agents (beta) sandboxes on Claude Models on Google Cloud (Anthropic managed), and two workspaces would be less admin.*

Use two Google Cloud projects, one for each untrusted workload. Workspaces inside a single project won't separate them on this platform. The worker's IAM role applies to every workspace in the project, so a worker serving the plugin workload could also reach the analysis workspace.

The advice to provision a separate workspace and environment per trust boundary relies on the environment service key, which is scoped to one environment's work queue. On a cloud platform the worker uses the platform's credentials instead of that key, and on Google Cloud the project is the line that counts.